**I bundled a Python script with a skill in my Claude plugin. What path do I write in the instructions so Claude can run it?**

Keep the script in a `scripts/` folder next to the skill's `SKILL.md`, then refer to it in `SKILL.md` by its path under `${CLAUDE_SKILL_DIR}`. For a script named `total.py` that takes a CSV file of receipts, the command is:

```
python3 ${CLAUDE_SKILL_DIR}/scripts/total.py receipts.csv
```

The script itself, `scripts/total.py`, could total the amounts like this:

```python
import csv
import sys

with open(sys.argv[1], newline="") as f:
    total = sum(float(row["amount"]) for row in csv.DictReader(f))
print(f"{total:.2f}")
```

You write the `${CLAUDE_SKILL_DIR}` form literally in `SKILL.md`, and each Claude app resolves the path.